With a free sprint ahead, the infrastructure team behind a translation tool for publishers wants to get moving. Their admin has already agreed to Anthropic's safeguards terms, and an engineer proposes configuring everything now and telling Anthropic afterward. The tool uses Claude Models on Google Cloud (Anthropic managed).

That order is backward for Enterprise Frontier Safeguards (EFS). Once the terms are accepted on this platform, or on Claude Platform on AWS, the next move is a message to the company's Anthropic account team asking for the setup steps that remain.

Having the steps in hand is still not the signal to begin. The team waits for one specific answer: confirmation from the account team that the organization can offer EFS to its customers. Work on the remaining steps starts after that confirmation arrives, so the sprint should be scheduled around it.